Good, warn and critical are the three status pills that mark a metric against its target, standing for on target, slipping and missed. They appear on a house-style HTML page that begins with a panel of three findings, shows headline metrics as stat tiles with the comparison written as each tile's context line, and lays out grouped rows in a table using right-aligned tabular-nums. A single quiet footer line lists any "n/a" sources. This page, called the visual artifact, is the default report format of report-builder in Anthropic's Small Business plugin.